The 2026 State of AI Agents Report asked which agentic tasks, meaning tasks carried out by AI agents, had been the most impactful for respondents' organizations. Beyond coding, data analysis and report generation led, named by 60% of respondents overall and by 65% of enterprises. Internal process automation ranked second, selected by 48% of all respondents and 52% of enterprises.